Ten milliseconds of audio per call is the pacing used when the Zoom plugin's Linux example sends PCM through a virtual mic. With a 32000 Hz sample rate and 2 bytes per 16-bit sample, the chunk length is `sampleRate * 2 / 100`. A loop steps through the buffer, passes each chunk to the `IZoomVideoSDKAudioSender` held in `sender_`, and sleeps 10 ms before the next. The loop sits in `onMicStartSend` of the Zoom Video SDK example class `VirtualMic`.

```cpp
sender_->Send(audioBuffer + offset, chunkSize, sampleRate);
std::this_thread::sleep_for(std::chrono::milliseconds(10));
```